To avoid loading everything into an agent's context at once, a skill file can stay small and point to resource files and scripts. A script bundled with the skill has a further benefit, since fresh code doesn't have to be written on each run. This approach is called progressive disclosure, and the team at Warp, the AI-powered terminal company, recommends it for writing self-improving agent skills.